**Only the oldest or newest slice of history shows up**

A veterinary supply distributor has a Ruby service that restores job status after each restart. It makes one request for the session's past events, and some jobs never appear as finished.

The jobs are workflow runs in Claude Managed Agents (beta), meaning executions of programs that an agent writes to run many agents. The event list is paginated, so one response may hold only part of the history. The service passes each response's cursor back as `page` and repeats until the cursor is missing or empty.

| Language | Cursor field | Value at the end |
| --- | --- | --- |
| Python, Rust | `next_page` | `None` |
| Ruby | `next_page_` | `nil` |
| Java | `nextPage` | `Optional.empty()` |
| PHP | `nextPage` | `null` |
| C# | `NextPage` | `null` |
| Go | `NextPage` | `""` |

In raw JSON the field is `next_page`, ending at `null`. C# and Go spell the request parameter `Page`, and the CLI uses `--page`.